**Consistent terminology in financial analysis with Claude**

Consistent terminology means using the same term for the same thing in every prompt of a financial analysis with Claude. The advice applies throughout the analysis, from the first data retrieval to the last calculation. If your opening request asks Claude for operating margin, for example, keep writing "operating margin" in the follow-up prompts that refer to that metric.